A report-drafting app turns on `resumption` in its Claude requests to use Resumable Messages. Its refusal handler, copied from another project, reads `stop_details.fallback_credit_token` and finds `null` every time.

That field belongs to fallback credit, a beta on the Claude Messages API in which a refusal returns a token that makes a retry on another model cheaper. Its tokens don't combine with Resumable Messages. When a request has `resumption` on, its refusals return `null` in both `fallback_credit_token` and `fallback_has_prefill_claim`, the flag that says whether a partial answer can be continued. Such a request also can't send `fallback_credit_token`.

The saving is still available. With Resumable Messages, retry on another model using the resumption token, which gives the same credit. The copied handler's check of those two fields can be removed for these requests.